A game studio's IT generalist entered the company's Claude organization ID in the Claude Desktop profile. He expects it to cover the two Claude Console organizations that the developers bill their Claude API usage to, since they all belong to the same company.

It doesn't: a Claude organization's ID doesn't cover a Claude Console organization. Each Console organization has to be listed by its own ID. For each one that he allows, he goes to **Settings > Organization** in Claude Console and copies the **Organization ID**. He then adds those IDs to `forceLoginOrgUUID`, in a JSON array with the Claude organization's ID:

```json
["<Claude organization ID>", "<first Console organization ID>", "<second Console organization ID>"]
```

The list alone doesn't block other Console organizations. For Claude Desktop 5.11492.0 or later to refuse them, he also sets `enforceConsoleSignInOrgList` to `true` in the same managed profile.